Input data and MCP (Model Context Protocol) server credentials both reach a Claude Managed Agents (beta) session at creation time, through separate optional parameters. Start from a common base naming the existing agent, the environment and `async_tools: { type: "enabled" }`. For an uploaded file that the agent should see, add `resources`. For credentials matching the agent's MCP server URLs, add `vault_ids`. In TypeScript, the credentials case looks like this:

```typescript
const session = await client.beta.sessions.create({
  agent: agent.id,
  environment_id: environment.id,
  async_tools: { type: "enabled" },
  vault_ids: [vault.id],
});
```

The file case uses `resources: [{ type: "file", file_id: file.id, mount_path: "/data.csv" }]` in that last position.